Some Go programs need Claude API list results one page at a time, either to read only the first page or to handle each page as a group. The Anthropic Go SDK serves this with its `.List()` methods, whose result exposes `Data` for the items and `.GetNextPage()` for moving on. The code below prints how many message batches each page holds, stops when `page` is `nil`, and examines the error after the loop:

```go
page, err := client.Messages.Batches.List(context.TODO(), anthropic.MessageBatchListParams{
	Limit: anthropic.Int(20),
})
for page != nil {
	fmt.Println(len(page.Data))
	page, err = page.GetNextPage()
}
if err != nil {
	panic(err.Error())
}
```